**How to redeem a Claude gift subscription you received**

A Claude gift subscription is a Claude plan that someone else bought for you. New gifts can't be purchased at the moment, so these steps concern gifts that were bought while purchasing was still available.

1. **Find your gift.** If the giver chose email delivery, the gift went directly to your inbox. That email contains the giver's personalized message along with a redemption button.

2. **Check for a mobile subscription.** If you have an active Claude subscription on mobile (iOS or Android), you need to wait until that mobile subscription ends before you redeem the gift.

3. **Redeem on the web.** Gift redemption takes place on the web, at claude.ai/gift/redeem.

4. **Leave your payment card aside.** You don't need a credit card to redeem a Claude gift subscription.

**If you were given more than one gift.** Redemptions can't be combined. A recipient cannot redeem multiple gifts at one time and cannot stack redemptions. Suppose your sister and a coworker each sent you a Claude gift email: you can't redeem both together or pile the second on top of the first.

Before you begin, then, the two things to confirm are that no iOS or Android subscription is still active and that you are redeeming a single gift.